**I came across PicPay's plugin on the Claude marketplace, but the description is in Portuguese and I can't read it. What does it say the plugin connects to?**

According to PicPay's listing on the Claude marketplace, the plugin integrates artificial intelligence directly with PicPay's core banking. The Portuguese sentence reads: "Integre a inteligência artificial diretamente ao core banking do PicPay." In English, that is "Integrate artificial intelligence directly with PicPay's core banking." The term "core banking" appears in English in the original. The listing goes on to say that a user's agents can carry out operations, manage "cofrinhos" (piggy banks) and check balances in real time.